**Q: I have an OpenShell sandbox from Anthropic's quickstart that can only reach the Anthropic API. Do I have to recreate it to let curl reach another site?**

No. In the NVIDIA OpenShell self-hosted sandbox demo of anthropics/claude-quickstarts (`managed-agents/self-hosted-sandboxes/openshell`), each Claude Managed Agents session runs in its own sandbox. That sandbox's network rules can change after creation, whether it is running or stopped. With the sandbox's name in `$sandbox`, this command adds a rule called `example` that lets curl reach example.com:

```sh
openshell policy update "$sandbox" \
  --rule-name example \
  --binary /usr/bin/curl \
  --add-endpoint example.com:443:read-only:rest:enforce
```

To take the rule out again, remove it by name:

```sh
openshell policy update "$sandbox" --remove-rule example
```

File rules differ: they are fixed once a sandbox has started, so changing those does need a new sandbox.